Filtering or grouping usage and cost data by parent organization became possible in anthropic-sdk-python, Anthropic's Python SDK, on 2026-11-09 with release 2.7.0. Errors about cost report size limits got their own codes on 2026-11-30 in 2.15.0. Earlier, on 2026-10-23, the older reports had been labeled legacy when the by-dimension usage and cost reports were introduced in version 2.2.0.